**Q: Does the cache marker for Claude tools go inside `input_schema`, or somewhere else?**

Outside it. In a Messages API request, `cache_control` is a sibling field of `name`, `description` and `input_schema`, and you add it to the final tool only. In Python:

```python
tools=[
    {
        "name": "search_documents",
        "description": "Search through the knowledge base",
        "input_schema": {
            "type": "object",
            "properties": {"query": {"type": "string"}},
            "required": ["query"],
        },
    },
    {
        "name": "get_document",
        "description": "Retrieve a specific document by ID",
        "input_schema": {
            "type": "object",
            "properties": {"doc_id": {"type": "string"}},
            "required": ["doc_id"],
        },
        "cache_control": {"type": "ephemeral"},
    },
]
```

That marker is a prompt cache breakpoint. Sitting on `get_document`, it caches every tool definition, including the unmarked `search_documents`. The tool list therefore uses one of the request's four breakpoints, and the other three remain for instructions, retrieved documents and conversation history.